Automatic renewal on a Claude Enterprise MCP tunnel covers less than it might appear to. With a setup token or your own certificate authority (CA), the stack's setup component renews the server certificate, but the CA itself is a separate matter. One duty stays with you under all three certificate options: replacing the CA before the deadline tied to its expiry.